The information methods of the Zoom Video SDK UI Toolkit return details about the session, its users and the toolkit. The ui-toolkit skill of the partner-built Zoom plugin in Anthropic's knowledge-work-plugins repository lists five:

- `getSessionInfo()` gets session details.
- `getCurrentUserInfo()` gets the current user.
- `getAllUser()` gets all participants.
- `getClient()` gets the underlying Video SDK client.
- `version()` gets version info.